A game studio wants an agent to run build scripts on its own machines. An engineer has begun writing a process by hand to carry out the agent's shell and file operations and send the results back.

Claude Managed Agents (beta) provides prebuilt workers that drive a `self_hosted` environment. In sessions with that kind of environment, the integration is responsible for providing `agent_toolset` results through `user.tool_result` events. The SDK helpers and the CLI do this automatically, which covers the part that the engineer was writing.

The studio can use a prebuilt worker in place of the hand-written process. The workers have `ant beta:worker` CLI flags, environment variables, filesystem paths and SDK helper options. Those four areas are what the engineer needs to look at when setting up a worker on the studio's machines.